**Leaving a session versus ending it for everyone**

Only the host can end a Zoom Video SDK session for all participants. In the web example of the Zoom plugin for Claude, the Session Join Pattern, a boolean named `end` separates that action from simply leaving: it is `false` by default, and `true` ends the session. Either way a cleanup follows that nulls the stream, with a comment reminding the developer to remove listeners and clear the interface. The SDK method that receives the flag is `client.leave()`.

```javascript
await client.leave(end);
console.log(end ? 'Session ended' : 'Left session');
cleanup();
```